**Sort order of List External Keys**

The Claude API's List External Keys endpoint, `GET /v1/organizations/external_keys`, orders its results by creation time, newest first. The external key config that was created most recently in the caller's organization leads the listing, and older configs follow it. Fetching later pages with the `next_page` cursor therefore moves further back in time, toward the configs that were created earliest.